A podcast platform builds raw HTTP requests to get chapter markers as JSON. The integration dates from Claude Opus 4.5 and puts its schema settings in a top-level `output_format` field. During an upgrade to Claude Opus 5.6, the developer strips out old beta headers, and the requests begin returning 400 errors.

The `output_format` parameter belongs to structured outputs, the feature that shapes replies to a JSON schema, and it is deprecated. Sent in the request body to Claude Opus 5.6, it produces a 400 error unless the request also has the `structured-outputs-2025-11-13` beta header.

Adding that header avoids the error, but the proper migration from Claude Opus 4.5 or Claude Opus 4.1 is to move the value to `output_config.format`. The SDK spellings differ: `output_config.format_` in Ruby, `outputConfig.format` in Java and PHP, and `OutputConfig.Format` in C# and Go.